Suppose a Ruby job has submitted many product descriptions to the Claude API in one Message Batch and now needs Claude's output for each one. Guessing at a method called `results` leads nowhere, since the Ruby SDK doesn't define `batches.results`. The output is read by passing the batch ID to `results_streaming` and looping over what comes back with `.each`:

```ruby
outcomes = {}
client.messages.batches.results_streaming(batch.id).each do |entry|
  outcomes[entry.custom_id] = entry.result
end
```

Here `client` is the Claude Ruby SDK client, and `batch` is the object returned when the batch was created.